`anthropic_beta_claude_tag_slack_workspace` and `anthropic_beta_claude_tag_bundle_target` respond differently to a destroy in Terraform. For the first, which holds a Slack workspace's Claude Tag settings, Terraform just stops managing the workspace, and the stored settings remain. For the second, which attaches a Bundle to a channel or workspace, the destroy detaches that Bundle. Both are part of the beta Claude Tag API, available to Claude Enterprise organizations only.